**What should I alert on after requiring customers' own tokens?**

*I run on-call. With `disable_operator_only_auth` on, I planned to watch each customer's link status to catch leftover legacy code. Enough?*

Link status won't reveal it. Alert on `403 user_profile_not_billable` in your logs. In Linked billing (Claude Platform OAuth beta), `disable_operator_only_auth` stops your operator service account from billing customers without their own access tokens. If an old code path still calls Claude as the service account alone and sets `bill_to: "user_profile"` for a linked customer, the request is refused with that error. The customer continues to show as **Linked** throughout. When the error appears, find the caller and have it send the customer's access token in place of the service account's credential.